The organization label is a Google Cloud KMS label whose name is `anthropic-org-<ORGANIZATION_UUID>` and whose value is `true`. A key must carry it to serve as a customer-managed encryption key (CMEK) for Claude, because Anthropic's verification fails on a key without it. Replace `<ORGANIZATION_UUID>` with your Anthropic organization ID, which is the UUID without the `org_` prefix, and write it in lowercase. In the Google Cloud console, the name goes in **Key 1** and `true` goes in **Value 1** when you create the key.